"In healthcare, you're not running experiments on users," said Jason Dehler, Blank Metal's Healthcare practice lead, who added that a model has to stay in bounds, respond with clinical accuracy and escalate appropriately if something goes wrong. The team building Wondr Health's AI coach, Wonda, favored proven and dependable tools picked for production reliability over novel ones. That principle guided its infrastructure decision, which was to run Claude on Amazon Bedrock.